A concert venue builds each night's seating plan as text in memory. To upload it under a sensible name, the Go developer first writes a temporary file, opens it, uploads it and deletes it.

The detour is unnecessary. The Anthropic Go SDK offers the `anthropic.File()` helper, which wraps any reader and takes three arguments: the reader, the file name and the content type. It accepts a `strings.NewReader(...)` as readily as a file from `os.Open()`:

```go
fileMetadata, err := client.Files.Upload(context.TODO(), anthropic.FileUploadParams{
	File: anthropic.File(strings.NewReader(plan), "seating-plan.json", "application/json"),
})
if err != nil {
	panic(err)
}
fmt.Println(fileMetadata.ID)
```

Here `plan` is the string that holds the seating data. The upload reaches the Claude API named `seating-plan.json` with the type `application/json`, and the returned metadata has the file's `ID`.